During a release check for a warehouse-safety checklist app, a tester links a test organization and a script sends a billed request in the same instant. The request is refused with `user_profile_billing_not_authorized`, although the identical request passes a little later.

Timing explains it. In Linked billing on Claude Platform (beta), a connection ties a customer's Claude organization to one of the app's user profiles, and a new one can take about 10 seconds to work after the code exchange. A first request refused with this code inside those 10 seconds should be sent again once they have passed. On `/v1/messages`, the code appears in `error.details.error_code`.

The script can record when the exchange finished and resend after the 10 seconds. If the request is still refused then, the new-connection delay isn't the cause, and the error needs its own fix.